**Skipping the MCP client**

A two-person team has found a remote MCP server whose tools its Claude-based assistant should use, and it would rather not run an MCP client. Claude Platform has a feature for that case: it links Claude to remote MCP servers and lets Claude call their tools, with no client operated by the team. That feature is the MCP connector.